A podcast-editing service already has a container image full of audio tools and wants agent jobs to run inside it, one container per job. In the spawn script setup of Claude Managed Agents (beta), a script launches a sandbox per session, and the image needs the `ant` CLI as its worker:

```dockerfile
FROM your-base-image
ARG ANT_VERSION=2.24.0
ARG TARGETARCH
RUN ARCH=$([ "$TARGETARCH" = "arm64" ] && echo arm64 || echo amd64) && \
    curl -fsSL "https://github.com/anthropics/anthropic-cli/releases/download/v${ANT_VERSION}/ant_${ANT_VERSION}_linux_${ARCH}.tar.gz" \
 | tar -xz -C /usr/local/bin ant
WORKDIR /workspace
VOLUME /workspace
ENTRYPOINT ["ant", "beta:worker", "run"]
```

With `ant beta:worker run` as the entrypoint, a starting sandbox takes its session details from environment variables, serves that single session, and then exits. `/workspace` is both the working directory and a volume.

The audio image has to provide `/bin/bash`. As for `curl`, the build calls it for one purpose only, which is downloading `ant`.